Choosing a platform for an application with a large tool catalog comes down to avoiding two gaps. On-demand tool discovery is absent from Managed Agents, and from the Converse API on Amazon Bedrock (`bedrock-runtime`), where InvokeModel is the API to call. Elsewhere the Messages API supports it on all models: Microsoft Foundry, Claude Platform on AWS, Amazon Bedrock, the Claude API, and both the Google managed and Anthropic managed forms of Claude Models on Google Cloud. The feature in question is Claude's tool search tool.